A credential update in the Claude Tag API, which is in beta and limited to Claude Enterprise organizations, normally keeps the values of fields that you omit. Certain updates to a Claude Tag Bundle credential (the stored secret that lets Claude call an outside service from Slack) must include the secret anyway. Adding a host is one such change, so that request carries the secret together with the new host list.